Message queueing during Research arrived in Claude Desktop v1.32885.1, released on 2026-08-18 and listed among that version's general changes. It covered the case where a user sent a message while a Research run was still in progress. Claude Desktop placed that message in a queue and sent it once the Research report was ready.